On Amazon Bedrock, the agent toolset of Claude Managed Agents comes with one gap. The toolset, meaning the built-in tools that Claude calls during a session, is offered there in beta for all models, yet two of its eight tools are missing: web fetch (`web_fetch`) and web search (`web_search`). The gap leaves `bash`, `read`, `write`, `edit`, `glob` and `grep` untouched.